**Discernment and Diligence in the 4D Framework**

Discernment and Diligence are two of the four competencies in the 4D Framework for AI Fluency, which describes effective collaboration with AI tools such as Claude. Discernment is the thoughtful, critical evaluation of AI outputs, processes, behaviors and interactions, including their quality, accuracy and appropriateness and where they could improve. Diligence is using AI responsibly and ethically. It covers thoughtful choices about AI systems and interactions, maintaining transparency, and taking accountability for AI-assisted work.